Developers who need to work out when to hand tasks to other models, and how to put Claude Fable in an advisory role that sets strategy for them, can find a framework for that thinking in an on-demand session from Anthropic. Brad Abrams and Jeremy Hadfield, members of Anthropic's Technical Staff, present it. The webinar's title is "Building on the Claude Platform: Claude Fable 5 and model orchestration patterns."